**`tasks/get` in the SEP-2322 persistent workflow**

`tasks/get` returns the current state of a Task, and the client calls it periodically in the persistent workflow example of Model Context Protocol proposal SEP-2322 (Multi Round-Trip Requests, created 2026-02-03). Its params hold the `taskId`:

```json
{
  "jsonrpc": "2.0",
  "id": 2,
  "method": "tasks/get",
  "params": {
    "taskId": "echo_dc792e24-01b5-4c0a-abcb-0559848ca3c5"
  }
}
```

The result includes `status`, with values such as `input_required` or `completed`, plus `taskId`, `statusMessage`, `createdAt`, `lastUpdatedAt`, `ttl` and `pollInterval`. The SEP is Final and kept as a historical record, so the current MCP specification is authoritative.